A sales operations analyst is asked whether her team should build hands-off automation straight away or first prove that the manual-trigger versions work. She wants an example of how another company ordered the steps.

Franz-Josef Schrepf, Head of Enterprise Revenue and Partnerships at OpusClip, described his team's order when discussing its plan for proactive agents: "We've already validated the workflows. Now we want them running continuously." At OpusClip, an AI video clipping platform, each new use case starts with unstructured data dragged into Claude Code. Once the output is validated, the process becomes a Claude Code skill, a set of instructions stored in a shared GitHub repo and run with a command such as `/renewal-analysis`. The planned step after that was agents that flag risks and surface insights without waiting for a slash command or a scheduled report.